**Testing the transcripts role inside one sub-prefix**

When the setup of a customer's Amazon S3 bucket for Enterprise Frontier Safeguards (EFS) is checked, the transcripts role puts a probe object in the bucket, lists its versions and deletes it. Those permissions stop at `transcripts/test-setup/*`. Writing the probe succeeds only with SSE-KMS (`aws:kms`), the ARN of the bucket's key, and an `If-None-Match` condition on the request. The Terraform policy unlocks all of this for one `aws:SourceIdentity` value, `anthropic-efs-transcripts-check`. A review-only copy shows that policy; the customer runs nothing but the file from the **Connect storage** dialog box.